Choosing a Haiku model for an agent that navigates webpages or uses a mouse and keyboard involves no comparison of versions, because only one qualifies. The choice of platform doesn't narrow things either: every platform offering the browser and computer use toolsets from the Python and TypeScript SDKs lists it, even Microsoft Foundry (hosted on Azure), which has the fewest models. Available as a beta over the Messages API, that model is Claude Haiku 5.5.